Which licenses a Legal Builder Hub user can install under depends on how the skills will be used. `/legal-builder-hub:skill-installer` will not fetch a skill unless its license appears under `licenses:` in `allowlist.yaml`, and the starting contents of that list come from one setup answer: Personal, Firm-internal or Product-embedding. This answer is the deployment context. The `legal-builder-hub` plugin's `cold-start-interview` skill collects it and saves it in the profile's `## Sources I trust` section in the form `Deployment context: [personal | firm-internal | product-embedding]`.